`npm config delete allow-scripts --location=user` removes the whole `allow-scripts` list from the user npm config, undoing the setting that let npm run Claude Code's install scripts.

```bash
npm config delete allow-scripts --location=user
```

Since this drops every package in the list, the alternative is to set the list again without `@anthropic-ai/claude-code`. With either method on npm 12, `Error: claude native binary not installed.` returns after your next Claude Code update.